The existing Claude Haiku 4.5 string in an Amazon Bedrock integration shows which Claude Haiku 5.5 ID replaces it. A string ending in `-20251001-v1:0`, starting with `global.` or a regional prefix, belongs to `bedrock-runtime`, where the new model also takes regional prefixes. The plain `anthropic.claude-haiku-4-5` belongs to `bedrock-mantle`. The swaps are:

```text
global.anthropic.claude-haiku-4-5-20251001-v1:0  ->  global.anthropic.claude-haiku-5-5
anthropic.claude-haiku-4-5                       ->  anthropic.claude-haiku-5-5
```

The first line applies to `bedrock-runtime` and the second to `bedrock-mantle`.